**Why lead time is added to a 60-day order**

A delivery must hold out until the following delivery arrives. An order that ignores the vendor's lead time therefore comes up short by precisely that number of days, cycle after cycle. To prevent this, the standard quantity covers 60 days and the lead time together, at the average daily sales of the past 28 days, before corrections for pack size, the vendor's minimum order, and units already ordered. That is the default sizing rule of inventory-planner, a skill in Anthropic's Small Business plugin.